**Q: My Claude Code jobs sometimes run for hours in the background. What can Claude do when one hits the time limit, or gets stopped because the machine is short on memory?**

Claude Code 2.1.349 improved both situations. A background command has a two-hour limit, and in cloud sessions, `-p` sessions (started with `claude -p`) and Agent SDK sessions, Claude can now keep waiting for a long job or resume it when the command reaches that limit.

The second improvement concerns background commands that are stopped because memory runs low. Claude can now restart such a command, either to keep waiting for something or to resume a job.